**`claude_project_document_uploaded`**

`claude_project_document_uploaded` (object `ClaudeProjectDocumentUploaded`) is the Compliance API activity type that records a document being uploaded to a Claude project. It is returned by `GET /v1/compliance/activities`. The required fields `claude_project_document_id` and `claude_project_id` identify the uploaded document and the receiving project. Optional fields are `filename`, `inference_hooks_not_checked_reason` (why the document was stored with no verdict from the Inference hooks endpoint) and `purview_sensitivity_labels` (the Microsoft Purview sensitivity labels of the file that the document's text was extracted from).